**Can't find `download` on `client.skills().versions()`**

*I want the actual content of a skill version. In the Anthropic Rust SDK, `client.skills().versions()` only shows me create, retrieve, list and delete.*

Switch to the beta client for this call. The non-beta `client.skills().versions()` has those four methods only, while `client.beta().skills().versions()` adds a fifth, `download(VersionDownloadParams)`. It sends this request:

```
GET /v1/skills/{skill_id}/versions/{version}/content
```

Awaiting `client.beta().skills().versions().download(...)` returns a `ByteStream` with the version's content. That differs from `retrieve` on the beta client, which omits the `/content` suffix and returns a `BetaSkillVersion`.